**After the admin copy to my new machine, can I just read my Code session environment variables off the old Claude Desktop and retype them?**

No, because the app masks saved values. When Claude Desktop on third-party (3P) data is copied to a new device, you enter the environment variables for Code sessions again, and you take them from their original source, meaning wherever you first got the values. Plugins need attention after a copy too. Add any keys, sign-ins, or settings that your plugins need, and set the command permissions for plugins again on the new device.